**Q: In Claude Enterprise I keep wanting to apply a setting to everyone except our contractors. Am I missing a per-person option somewhere?**

Probably not. What you're likely missing is a group. In Claude Enterprise, nearly every control, including surfaces, connectors, governance and caps, is configured for a group (a named set of members) rather than for individuals. A handful of settings are the exception and act as organization-wide ceilings instead. When you catch yourself wanting to target a subset like "everyone except contractors" or "just these three members," that usually means your structure needs another group. Define a group that matches the subset and attach the control there.